Check your role first: only with the admin role in a Claude Console organization can you set up keyless access to Claude for an Apple app. Next, look up the Apple Developer Team ID and decide which workspace pays. A workspace with Anthropic Human Review turned off won't work, and whichever one you select stays attached for good. The record that you create with these inputs is an app integration, which the beta Swift package Claude for Foundation Models relies on for its App Attest mode, `.appAttest`.